**Standard data retention (Claude Console option)**

**Standard data retention** is the option that sets a workspace to 30-day retention in an organization with legacy zero data retention. It appears on the Claude Console Data retention page, `platform.claude.com/data-controls/retention`, where the dropdown menu at the top selects the workspace. Some organizations, such as those approved for Enterprise Frontier Safeguards, see it labeled **Anthropic managed**. If the Business Associate Agreement (BAA) covers protected health information (PHI) only when zero data retention (ZDR) is used, don't send PHI through a workspace set this way.